**Q: I put a hook in my skill's frontmatter and started Claude Code, but nothing happens. Aren't skill hooks active from session start? When do they go away?**

They aren't active from the start. A hook defined in a Claude Code skill's frontmatter doesn't run before the skill is invoked, either by you or by Claude. Invoke the skill first, then trigger the event the hook listens for.

Skill hooks are removed when you exit, or when you leave the conversation with a command such as `/clear` or `/resume`. If you want one taken away sooner than that, the `once` field is the option to use. Subagent hooks follow a different lifetime: Claude Code removes those as soon as the subagent finishes.